Outcomes, Multiagent, Vaults, Credentials and Deployments are features of Claude Managed Agents, which is in beta. Each is enabled by `managed-agents-2026-04-01`, the very header that enables agents and sessions, so adopting any of them introduces no new header value. Memory Stores is different: its endpoints use `agent-memory-2026-07-22`, which replaces the general header there. A memory store request that sends both gets a 400.